One team calls the Claude API through the Anthropic Python SDK, and another sends raw HTTP requests. Both want the API's spans in their own OpenTelemetry traces, and they get there differently. The SDK team opens a span, for example with `tracer.start_as_current_span("summarize_issues")`, and calls the SDK inside it. The raw HTTP team, like anyone using a client other than the SDK, puts the active span's trace context into the request headers, where it appears as `traceparent`.